**Q: I'm new to Zoom Phone. My understanding is that the endpoints under the Line Keys tag work per extension. Have I got that right?**

A: Yes. All three Line Keys operations in the Zoom Phone API have an extension ID in the path, according to the endpoint inventory in the Zoom plugin of Anthropic's knowledge-work-plugins repository:

```
GET    /phone/extension/{extensionId}/line_keys
PATCH  /phone/extension/{extensionId}/line_keys
DELETE /phone/extension/{extensionId}/line_keys/{lineKeyId}
```

GET (`listLineKeySetting`) returns line key position and settings information. PATCH on the same path (`BatchUpdateLineKeySetting`) batch-updates that position and settings information. DELETE (`DeleteLineKey`) deletes a line key setting, and it is the only one of the three that also needs a `lineKeyId`.